A request to an API that manages a Claude Console or Claude Enterprise organization, such as the Admin API, has to present its credential in a header. With an Admin API key you have two choices, shown below, and either one works. With an `org:admin` access token, use the first form: the word `Bearer` followed by the token, sent in `Authorization`.

```text
Authorization: Bearer <credential>
x-api-key: <key>
```